Anthropic's migration guide for Claude Sonnet 5.6 is written for one kind of code: applications that call Claude through the Messages API. It helps those applications move from an earlier Sonnet model or a Haiku model, and it covers the new model ID, the settings that return errors, the thinking changes, and a checklist for each starting model. Claude Managed Agents falls outside that scope. A developer who runs agents with Claude Managed Agents follows a separate set of steps for moving an agent to a new model.